At a small design agency, Marco administers the company's Claude organization. Last week he switched on a plugin for his staff through the claude.ai website, and now a front-end developer asks whether it will also be available in her terminal coding sessions or whether Marco has to set it up twice.

The place Marco used is the plugins page in claude.ai's **Organization settings**, at `https://claude.ai/admin-settings/skills?tab=inventory`. An administrator turns plugins on for members' claude.ai accounts there, and those plugins reach Claude Code as synced plugins. The developer's question therefore has a direct answer: plugins enabled on that page carry over to Claude Code by this route.

Synced plugins are distinct from Claude Code's managed settings, the organization-wide policy in which an administrator uses `extraKnownMarketplaces` and `enabledPlugins` to decide what Claude Code installs on each machine.